Rewriting already-sent content during a run of Claude's beta SDK tool runner is best avoided, since the edit can fail in two ways. One concerns reasoning content: on a model with preserved thinking, thinking blocks later than the edited system prompt, tools or message become invalid. The other is a restriction on the system prompt, tools and fixed parameters, none of which may be edited. That restriction goes away if the runner is created without the feature behind it, the message thread, which is on by default wherever threads are available.